The sandboxes that Kwame's tool builds for a payments team listen for SSH on port 2222, and each one checks out code into a different folder. A plain hostname can't tell Claude Desktop either detail when a developer creates a machine for Claude Code.

The command in an `sshHostCommands` entry, which Desktop runs to create a machine and learn its host, can print one JSON object in place of a single line. The object has a required `sshHost` and an optional numeric `sshPort`:

```json
{"sshHost": "dev@devbox-1234.example.com", "sshPort": 2222}
```

To pick the folder per machine, Kwame adds `startDirectory`, which replaces the `startDirectory` set in the entry:

```json
{"sshHost": "dev@devbox-1234.example.com", "sshPort": 2222, "startDirectory": "~/ledger"}
```

The port is a number, not a quoted string. The command prints nothing else on standard output and exits with code 0.